Some administrators open the Microsoft 365 admin center to deploy Claude for Microsoft 365 for Claude for Government (currently early access) and find a different page in place of **Settings > Add-ins**, the page that GCC, GCC High, and DoD tenants deploy from. They can still deploy the add-in as a custom app with the app type set to **Office Add-in**. The **Upload custom apps** option for this is on the page their admin center shows instead, **Settings > Integrated apps**.